**Filling in a feature fact sheet for outcomes in Claude Managed Agents. Release status, header, availability, data retention?**

Outcomes, which let an agent iterate toward a rubric-graded result, are a beta feature of Claude Managed Agents. The beta header is `managed-agents-2026-04-01`. Availability, in beta on each, covers the Claude API, Claude Platform on AWS, and Claude Models on Google Cloud (Anthropic managed).

For the retention row, the feature is not eligible for ZDR (Zero Data Retention). The one exception is self-hosted Managed Agents under Legacy ZDR. Sessions are stateful resources, and their transcripts persist until you delete them.